**Q: What makes crm-autopilot suggest changing a deal's next step or close date, and when does it leave the amount alone?**

The cleanup example for crm-autopilot, in Anthropic's Small Business plugin, decides each from the customer's recent email. On the made-up HubSpot deal "Acme Q2 Expansion," the next step says "send pricing," but the Apr 18 email shows pricing was already sent and confirmed, so the skill proposes "wait for legal review sign-off." The close date is May 15, while the customer wrote that signing "should be mid-June," so it proposes June 15. The amount, USD 18K, gets no action because the email confirms 50 seats at USD 360, which equals USD 18K.